An archive tool for a community radio station files Claude-written episode summaries under the response ID. Its Java code has one null check that lumps together several cases: no ID in the reply, an explicit null, a normal string, and some other shape.

In the Anthropic Java SDK, the raw value from `_id()` is a `JsonField` that separates them. Test `isMissing()` first for a property absent from the JSON response, then `isNull()` for literal null. Otherwise read it with `asString()`, which returns `Optional<String>`, or with methods such as `asNumber()` and `asBoolean()`. For a value that isn't the documented type, `asUnknown()` with `convert` tries to deserialize it into your own class.

```java
JsonField<String> id = client.messages().create(params)._id();

if (id.isMissing()) {
    // absent
} else if (id.isNull()) {
    // literal null
} else {
    Optional<String> jsonString = id.asString();
    Optional<MyClass> myObject = id.asUnknown().map(value -> value.convert(MyClass.class));
}
```